**Version floors on the engineer's machine**

Helm at 3.19 or newer, cosign at 3 or newer, OpenSSL 3, `kubectl`, and a bash or zsh shell prepare an engineer for a Kubernetes deployment, which may go through Helm itself, Argo CD, Kustomize, or `kubectl apply`. An engineer working with a Linux host follows the Docker Compose setup. Both routes deploy the Claude Enterprise MCP tunnel stack.